**Q: Defining types for Claude API responses. What does a `tool_use` block look like when it comes from the browser or computer toolset?**

For the Messages API client toolsets `computer_toolset_20260801` and `browser_toolset_20260801`, Claude calls one member tool per `tool_use` block, and three fields matter:

- `name` is the member's own name, such as `screenshot`.
- `toolset_name` is either `computer` or `browser`.
- `input` holds that member's parameters. It has no `action` field, so don't model one.

On the return side, `toolset_name` is echoed only by results for member calls, not by results for your other tools. Route on `toolset_name` and `name` together, since both toolsets use names like `screenshot` and a custom tool could reuse a member's name.